A team that maintains a single instructions file for several coding tools can avoid keeping a duplicate for Claude Code, according to Anthropic. Anthropic also says that a person opening such a project for the first time has no setup to do. Both points follow from one behavior: where a project contains no CLAUDE.md file, Claude Code reads the project's AGENTS.md file in its place.